Green (008000) in a Leveraged Buyout (LBO) workbook marks a link to another tab, while purple (800080) marks a link within the same tab. Black (000000) identifies a calculated formula and blue (0000FF) a hardcoded input. Alongside these colors, numbers sit right-aligned, and error values like #REF!, #DIV/0!, #VALUE! and #NAME? must not appear in any cell. The convention is set by the formatting checklist of the lbo-model skill, which Anthropic publishes in the model-builder plugin of the anthropics/financial-services repository.